**Q: The company's documents report Adjusted EBITDA, but I figured I could just label the row "EBITDA" on the financial summary slide. Close enough for the Pitch Agent's pitch-deck skill?**

A: It isn't. The skill's content mapping reference, `slide-templates.md` in anthropics/financial-services, says metric definitions on a financial summary slide must match the source documents. It names your exact case, EBITDA vs. Adjusted EBITDA, as one pair to watch, along with Revenue vs. Net Revenue. (EBITDA is earnings before interest, taxes, depreciation and amortization.) Growth rates get similar attention: they should be calculated consistently, and a verification question asks whether they match the source documents or a manual calculation.